**Reviewing agent code that reasons and calls tools**

A code reviewer looking at a Claude API agent that both reasons and calls tools can ask four questions. Does the loop return the right blocks to the API? Does it account for changes made in the middle of a turn? How does it handle tool choice? Does it expect the reasoning in the places where it appears? Together these questions cover thinking with tool use. The reviewer can also check `max_tokens`, since each request of a tool loop carries its own limit.